**We upload scratch files to Claude all day and I'm tired of running a cleanup job. Can files in the Files API time out by themselves? Could I extend the timer later?**

They can time out, but you can't extend the timer. Include the `expires_in_seconds` form field in the upload request. It takes an integer number of seconds from 3,600 (1 hour) to 7,776,000 (90 days). For a one-day lifetime, you'd send 86400.

The expiration is fixed at upload and can't be changed afterward, so pick the value up front. File responses report the result as `expires_at`, an RFC 3339 timestamp, which is `null` for files uploaded with no expiration. If your requests still send the old `files-api-2025-04-14` beta header, `expires_at` isn't returned.